The `/sprint-planning` skill in Anthropic's product-management plugin (repository anthropics/knowledge-work-plugins) produces a Markdown sprint plan from a template. The plan opens with the sprint name, dates, team size in engineers and a one-sentence goal:

```markdown
## Sprint Plan: [Sprint Name]
**Dates:** [Start] — [End] | **Team:** [X] engineers
**Sprint Goal:** [One clear sentence about what success looks like]
```

Sections follow for Capacity, Sprint Backlog, planned capacity versus sprint load, Risks, Definition of Done and Key Dates.